On a Python-only workstation, an engineer has finished test runs of a Claude app that sorts maintenance tickets for apartment buildings. Neither `node` nor `bun` is installed, so the report builders in the claude-api skill cannot run, and he wonders whether to write an HTML summary himself.

The skill's build-eval workflow has a defined fallback for that machine: a markdown table computed from `results.jsonl`, the file of result rows that the runner writes. The table lists each case, its split, and the mean of the primary metric for each variant of the app being compared. The mean covers only status-ok reps, meaning the repeated runs of a case that finished with an ok status. These are the same numbers that the builders would have written to `trajectory/scores.tsv`.

Alongside the table he lists the trace file paths, such as `traces/<id>_rep<k>.json`. Hand-rolled HTML remains off the table.